Clearing `enabled` (`Enabled` in C# and Go) is the last step in limiting Claude Tag to approved Slack channels. With the organization default off, audit every channel and workspace, then set `enabled` to `null` on each workspace and each unapproved channel that stores `true`, so it inherits the setting again. This Python SDK request clears it on a channel through the beta Claude Tag API for Claude Enterprise organizations, with an Enterprise Admin API key in `ANTHROPIC_API_KEY`:

```python
client = anthropic.Anthropic()

channel = client.beta.organization.claude_tag.slack_channels.update(
    "slch_011CZkZmRt4vNq8sHbYw2KdX",
    settings={"enabled": None},
)
```